**Enforcing Claude Code settings across a company**

*Q: I run DevOps for about 200 developers and want the same Claude Code tooling setup everywhere. My plan is to push a file into each person's `~/.claude`. Will that stick?*

A: `~/.claude` holds user-level defaults, so it's the wrong place for enforcement. Use managed settings, which IT or DevOps enforces org-wide and which user and project settings cannot override. They are intended for security policies, compliance requirements, or standardized tooling across a fleet like yours.

There are two ways to deliver them. Anthropic's servers can deliver them through the admin console, though this server-managed route applies only on eligible configurations, so confirm that yours qualifies. Alternatively, you deploy them to devices at an OS-level path outside `~/.claude`.